Step 6 in the step catalogue of Binder Gauntlet, the de novo miniprotein binder design guide in Anthropic's anthropics/life-sciences repository, is a final GPU pass with a held-out predictor. Its input is a single FASTA file holding the thirty or so selected designs. The tool is the structure predictor that was not used in steps 3–5 (re-prediction, scoring and the in-loop checks), run with more seeds than the screen used and writing to `predictions/final/`. Step 4, which covers scoring, pose agreement and clustering, is then run once more over that folder.